Always-on thinking is the largest change that Claude Sonnet 5.6 brings to Messages API code written for Claude Sonnet 4.6, Claude Sonnet 4.5, Claude Sonnet 4 or Claude Haiku 4.5. It applies even when a request doesn't ask for thinking. This Python SDK call omits `thinking` and still runs with it:

```python
client = anthropic.Anthropic()

response = client.messages.create(
    model="claude-sonnet-5-6",
    max_tokens=4096,
    messages=[
        {
            "role": "user",
            "content": "Analyze the trade-offs between microservices and monolithic architectures",
        }
    ],
    output_config={"effort": "medium"},
)
```

The `effort` value is the only request parameter that controls how much Claude Sonnet 5.6 thinks.